A lean consultant helping a stamping shop is puzzled. The assistant priced a job on the owner's rough guess at a labor figure, yet it refused when she suggested looking up a regional average, which seemed to her no less reliable.

The Claude for Manufacturing plugin draws the line by who supplied the number. A placeholder rate was recorded by the plant during the `onboarding` setup skill with a stated assumption, such as "assumed from last year's budget". It is the plant's own best guess, and the plant has seen it. A "typical Midwest shop rate" that the model reaches for, or a figure looked up anywhere, is in the words of the plugin's `secret-config.md` "nobody's number", and it is refused.

Of those two kinds, only the placeholder prices anything, and the lines it feeds carry the label "placeholder rate — not confirmed".